The integers 77 and -51 can encode the same eight embedding values in Voyage AI's output. Both stand for the bits 01001101, read with the most significant bit on the left, where a 1 marks a positive value and a 0 marks one that was zero or negative. Converting the bits directly to an unsigned `uint8` yields 77, which is the `ubinary` setting of `output_dtype`. Subtracting 128, known as the offset binary method, yields the signed `int8` value -51, which is the `binary` setting. Both settings apply only to models that support them.